The editor of a home gardening magazine, Hye-jin, suspects that visitors see the title of a long guide and leave without reading further. Her site uses Microsoft Clarity, and she wants to turn its reading numbers into better articles.

A skill named `clarity-content-insight-depth`, part of the Clarity Insights Skills - Automations.app plugin on the Claude marketplace, is meant for this work. It interprets three things in Clarity: article and content reading metrics, headline abandonment, and browsing patterns. The data it works from is aggregate Content Insights, and its purpose is to improve educational or editorial pages. Hye-jin's guides are editorial pages, and her worry about readers leaving at the title is a question of headline abandonment, so the skill fits both her content and her concern.